**How do I actually get a file into the Claude API? Do I put it in a JSON body?**

Not JSON. The Claude API has a dedicated Upload File endpoint, `POST /v1/files`, and its request body is `multipart/form-data`. You send the request with `Content-Type: multipart/form-data` and attach the file as a form part:

```bash
curl https://api.anthropic.com/v1/files \
    -H 'Content-Type: multipart/form-data' \
    -H 'anthropic-version: 2026-10-21' \
    -H "Authorization: Bearer $ANTHROPIC_API_KEY" \
    -F 'file=@/path/to/file'
```

On success, the endpoint returns a `FileMetadata` object that describes the stored file. The response body is JSON even though the request is form data, and in the example 200 response it carries values like the file's `id`, `filename`, `mime_type` and `size_bytes`.